Context management and domain expertise are what will set a team's agents apart, in the view of Anthropic's Applied AI team. Harness upkeep, it says, is for most organizations overhead that adds no product differentiation. The upkeep arises because a harness, the loop and machinery around the model, must be tuned to particular model behaviors, and because compaction, tool execution, caching and similar primitives differ between Claude and other models. Anthropic's offering in which the harness changes in step with the model is Claude Managed Agents.